Comparing one version of a contract with another and recommending fallback language is time-consuming work, according to Anthropic. Its legal team has Claude do the comparison across documents in Microsoft 365 and Google Docs, mark what changed, and draw recommended wording from the company's commercial playbook. These steps make up the team's contract redlining workflow.